**Firewall logs show our agent server dialing the Git host itself. Bug?**

All our outbound traffic is supposed to leave through the proxy, yet the self-hosted Claude Managed Agents server opens its own connection whenever a session clones. I also can't tell who holds the token during that call.

**Answer:** That's expected behavior. Git traffic doesn't use `HTTPS_PROXY`. Your server connects to the Git host directly, and your network must allow that connection for clones and pushes to work.

On the token: the agent works in the session's sandbox, and your server relays Git traffic between the sandbox and the host. The server adds your access token as the traffic passes through, so the token never enters the sandbox.